**Applying plugin changes without reloading or restarting**

Getting a plugin change to apply in Claude Code takes no extra step as of version 2.1.268. In VS Code, sessions that are already open pick up installs, enables, disables and uninstalls made in the Manage plugins dialog, and no restart is required. The follow-up `/reload-plugins` command is also unnecessary after an install, enable or disable, because the change applies on closing the `/plugin` menu.